cURL samples that show `https://api.anthropic.com` as the host need one edit before you use them with self-hosted Claude Managed Agents. Replace that address with `$ANTHROPIC_BASE_URL` so the request is aimed at your own server. Left as written, the command goes to Anthropic, and the credential in it goes there too.